Two analysts at a neuroscience institute have opposite complaints. Omar's cells still cluster by technology after integration, while Ingrid's run has smoothed away real biological differences. The troubleshooting table in the scvi-tools skill's sysVI reference (bio-research plugin, anthropics/knowledge-work-plugins) covers both cases.

When systems don't mix, as in Omar's data, the table says the system effects are too strong. Its fix is to use more genes and increase `n_latent`, the number of latent dimensions. In the reference's `integrate_cross_system` function, the defaults are `n_top_genes=4000` and `n_latent=30`, so those are the values he would raise.

Ingrid's problem is over-correction, which the table attributes to a model that is too aggressive. Its fix is to reduce `n_layers` or use scANVI. That same function trains with `n_layers=2`, in this line:

```python
model = scvi.model.SCVI(adata, n_latent=n_latent, n_layers=2)
```